An on-call engineer's agent runs on a workstation all shift and should hear about new incidents as they arrive. Her script asks the MCP server again every few seconds, and she would prefer one open line that she can hang up at the end of the day.

That is push delivery in the MCP Events extension (SEP-3415, created 2026-10-05, for protocol revision `2026-07-28` and later), available when an event type lists `"push"` in `delivery`. The client opens a long-lived `events/stream` request, one per subscription, so watching two services through separate subscriptions takes two requests. Over Streamable HTTP the server delivers events on the request's response stream; over stdio they arrive as notifications on stdout.

Closing or cancelling the request ends the subscription, and the server's state for it lasts only as long as the request.